**I keep seeing "code intelligence" mentioned for the Swift LSP plugin in Claude Code. I'm fairly new to Swift, so what does that actually get me in practice?**

The Swift LSP listing in the Claude plugin marketplace names four features as examples of what the plugin enables for `.swift` files:

- code completion
- jump-to-definition
- find references
- real-time diagnostics

These come from SourceKit-LSP, Apple's Swift language server, which the Swift LSP plugin integrates with Claude Code. The listing introduces the four with "features like", so they are examples of the plugin's code intelligence rather than a stated complete list.